**Q: I assumed Workload Identity Federation on the Claude Platform only works for raw HTTP calls to a handful of endpoints. If I use the SDK or Claude Code, I still need a key, right?**

No, that assumption is mistaken. Workload Identity Federation (WIF), the Claude Platform's way of replacing static API keys with short-lived credentials, covers all Claude API endpoints. That coverage includes calls made through Anthropic's first-party SDKs and through Claude Code. On the identity side, WIF is compatible with any OIDC-compliant identity provider, where OIDC (OpenID Connect) is the standard behind the signed token that the workload presents. Anthropic stated both points when it made WIF generally available on June 17, 2026.